**Case study: Bridgewater Associates' Investment Analyst Assistant**

**The firm and the project.** As of September 28, 2023, the asset management firm Bridgewater Associates was using Claude on Amazon Bedrock, the fully managed foundation model service of Amazon Web Services, to create an AI-enabled Investment Analyst Assistant. The tool was meant to support junior members of the firm's team and was described at the time as upcoming.

**The work it addressed.** According to Anthropic, Bridgewater seeks to uncover the cause-and-effect linkages that drive global markets. Its analysts therefore spend significant time understanding hypotheses and systematically stress testing them, often in code. They build charts and tables to test those hypotheses, synthesize findings and share research. Bridgewater's team was working with Claude to make this process more efficient and scalable.

**What the assistant did.** Aaron Linsky, CTO - AI/ML at Bridgewater Associates, called Claude "the highly capable model" behind the assistant, without naming a model version. He said the assistant "is able to take basic instructions, generate Python code, work through errors, and output charts and tables much like a first or second-year analyst would".

**Handling uncertainty.** Linsky added: "When the Investment Analyst Assistant isn't certain about the path to take, it will also ask clarifying questions before attempting to execute."

**Editing in place.** Analysts could also edit code in place, choosing when to use Claude and when to make a simple change themselves. Linsky said this enabled quicker loops and let the assistant iterate on the updated codebase, "something that many other chat-style assistants simply don't offer."